The gap-surfacer skill of Anthropic's claude-for-legal regulatory-legal plugin stores its tracker at `~/.claude/plugins/config/claude-for-legal/regulatory-legal/gap-tracker.yaml`. The template entry has thirteen fields:

```yaml
gaps:
  - id: GAP-001
    requirement: "[what the reg requires]"
    regulation: "[name + cite]"
    policy_affected: "[name or 'new policy needed']"
    gap_type: "partial"
    owner: "[name from policy index]"
    owner_slack: "[Slack user ID or handle, if known]"
    opened: 2026-03-01
    due: 2026-06-01
    status_verified: true
    status: "open"
    notified: false
    resolution: ""
```

`notified` is set to true once the assignment notification has been sent, and `resolution` is filled in when the gap closes.